To create a workspace in an organization from Go code, a program sends POST /v1/organizations/workspaces, and the Anthropic Go SDK method for that request is `client.Organization.Workspaces.New`. Reading a single workspace by its ID is a GET on /v1/organizations/workspaces/{workspace_id}, which the SDK exposes as `client.Organization.Workspaces.Get`. The result type is shared: a pointer to `anthropic.Workspace` plus an `error`. In the snippet, `body` is an `anthropic.OrganizationWorkspaceNewParams` value and `workspaceID` is a string.

```go
created, err := client.Organization.Workspaces.New(ctx, body)
fetched, err := client.Organization.Workspaces.Get(ctx, workspaceID)
```